**Comparing the identifying values on self-hosted Claude Managed Agents requests**

Apart from the conversation itself, requests from a self-hosted Claude Managed Agents server to its inference provider (the service that answers model calls) carry values that describe the caller. They differ in location and in what they disclose.

| Value | Location | What it says | What Anthropic can do with it |
| --- | --- | --- | --- |
| Server software and version | `User-Agent` header on every model call and every request to list models | Doesn't identify your deployment | Count usage of self-hosted Managed Agents where the header reaches Anthropic, such as Claude API and Microsoft Foundry calls |
| Session, agent, and environment IDs | `anthropic-managed-agents-session-id`, `anthropic-managed-agents-agent-id`, and `anthropic-managed-agents-environment-id` headers, on model calls when the Claude API is the provider | No name and no content, but each ID encodes when your server created it | Attribute usage to a session, an agent, or an environment |
| The label `cma-server` | Request body, as `metadata.user_id`, on calls that carry the field | Identical on every server | Count usage where the call reaches Anthropic, even if a proxy removed `User-Agent` |

An anonymous `User-Agent` header doesn't make a Claude API call anonymous, because the server's credential identifies your organization on those calls.

The body field has two consequences for any proxy or gateway that you operate. On calls that carry `metadata.user_id`, your proxy or gateway has to accept it, since rejecting the field causes every model call to fail. The field can also continue onward when a model gateway or proxy passes the call to another provider.